A drone-survey firm's deploy script needs the hostname assigned to its flight-log MCP server's connection, and the author has been guessing at what that name looks like.

With MCP tunnels on Claude Platform (research preview), each tunnel has a domain shaped like `abcd1234.tunnel.anthropic.com`. The Docker Compose install keeps it in the shell variable `TUNNEL_DOMAIN`, which later steps such as the proxy config substitute in.

If the tunnel was provisioned with programmatic access, the setup component has already saved the domain under `data/`. Load it, then print it to confirm:

```bash
export TUNNEL_DOMAIN=$(sudo cat data/tunnel-domain)
echo "$TUNNEL_DOMAIN"
```

A manual install has no setup component. There, open the tunnel detail page in the Claude Console, copy the **Domain** field, and set it yourself:

```bash
export TUNNEL_DOMAIN=YOUR_TUNNEL_DOMAIN_HERE
```